**When I ask the `/claude-api` skill to set up a team of subagents on Managed Agents, it uses `coordinator`, doesn't it?**

It did, but Claude Code 2.1.309 changed that. From that release, the `/claude-api` skill builds Managed Agents subagent teams on `multiagent_20261001` instead of `coordinator`.

The teams that the skill builds this way have dynamic workflows on by default. If you ask `/claude-api` in version 2.1.309 to create a Managed Agents subagent team, expect `multiagent_20261001` with dynamic workflows enabled, where earlier versions of the skill built on `coordinator`.